**Q: How do I install the Investment Banking Plugin?**

You have two options for the Investment Banking Plugin from Anthropic's anthropics/financial-services GitHub repository. The first is to run `claude` with the `--plugin-dir` flag pointing at the plugin's folder:

```bash
claude --plugin-dir /path/to/investment-banking
```

Replace `/path/to/investment-banking` with the actual location of the folder on your machine. Inside the repository, the plugin lives at `plugins/vertical-plugins/investment-banking`.

The second option is to copy the plugin into your project's `.claude-plugin/` directory. Either method is a documented way to install the plugin, which provides slash commands such as `/cim` and `/teaser` along with its skills for deal materials, presentations, and transaction support.